**Is there a way to freeze a Claude Managed Agents session so nothing more gets sent to it, without losing the conversation?**

Archive it. An archived session no longer accepts new events, its history is preserved, and its status becomes `terminated`. With the Python SDK (Claude Managed Agents is in beta):

```python
client.beta.sessions.archive(session.id)
```

The session can't be `running` when you do this. To stop an active one, send a `user.interrupt` event by itself, wait until the status is `idle`, and then archive. An open workflow run needs handling first as well: archiving might return a 400 error or might succeed and end the run, so ask the agent to stop its runs with a `user.message`, or let them finish.